Noor administers developer tools for an organization that already has the HIPAA configuration applied. She is setting up Claude Code for its engineers and would like a more complete example to work from than the general-purpose ones.

The `examples/settings` folder of the anthropics/claude-code repository includes a pair of files for an organization in that position. `settings-hipaa.json` and `managed-mcp-hipaa.json` are a fuller `managed-settings.json` and `managed-mcp.json` pair. Together they include sandboxing, a network allowlist, credential protections and local data retention.

A third file, `README-hipaa.md`, explains each choice and what to edit before deploying, so Noor should read it and make those edits first. The folder's main README presents its example files as starting points to adjust, and it says that users are responsible for the correctness of their own settings configuration.